Players arguing over a board game rule ask a referee app to check the publisher's online rules page. They want to see where the answer came from, and the developer wants huge pages to stop inflating each request.

Two optional parameters of Claude's web fetch tool in the Messages API cover this. `"citations": {"enabled": true}` turns on citations for fetched content. `max_content_tokens` sets the maximum content length in tokens, and longer content is truncated.

```json
{
  "type": "web_fetch_20250910",
  "name": "web_fetch",
  "citations": { "enabled": true },
  "max_content_tokens": 100000
}
```

The token limit is approximate, and it applies to text content, not to binary content such as PDFs, so a PDF rulebook isn't shortened by it. In Claude Managed Agents, the `web_fetch` entry of the agent toolset accepts `max_content_tokens` but comes without `citations`.